Removing Sonnet 4.5 from a cloud deployment

A release engineer notices that Claude Code jobs which ran for months on Claude Platform on AWS now fail. The team's configuration still names Sonnet 4.5.

Sonnet 4.5 has retired on four platforms: Google Cloud's Agent Platform, Microsoft Foundry, Claude Platform on AWS, and Claude Models on Google Cloud (Anthropic managed). Requests to it there fail, and that includes Claude Code's background tasks.

Whatever Claude Code version she runs, the fix is to replace Sonnet 4.5 with a newer model wherever her configuration names it. Places to look include:

- the `ANTHROPIC_DEFAULT_SONNET_MODEL` environment variable
- the `ANTHROPIC_MODEL` environment variable
- the `--model` flag in scripts
- the `availableModels` allowlist, which limits the models users can select

Claude Code versions before v2.1.332 on Agent Platform or Microsoft Foundry need extra care, because the `sonnet` alias itself resolves to Sonnet 4.5 there.